**Q: My handler gets `session.status_idled`, retrieves the Managed Agents session and looks for `stop_reason` on it. The field isn't there. Bug?**

No bug: the session object in Claude Managed Agents has no `stop_reason` field. The webhook payload doesn't carry the reason either, because payloads are thin and hold only the event type and resource IDs.

The reason lives in the session's event history. Take `data.session_id` from the webhook, list that session's events, find the latest `session.status_idle` event, and read its `stop_reason`. A value of `budget_reached`, for example, means the session paused at its budget.

Watch the spelling. `session.status_idled` is the webhook `data.type`, while `session.status_idle` is the session event type used on the SSE stream. The two belong to separate namespaces, so keep separate constants for them.